A spreadsheet-formula helper reports a 95% pass rate, yet its developer notices that the test runner gives every failed case a complete second go and records whichever outcome came last. Token totals come from that last go as well.

When an eval runner re-runs whole failed cases, someone has to decide which attempt's grade lands. The default is strict: a case that passes only on retry is graded as a fail. Under that rule, a formula case that failed first and passed second counts against the variant.

Usage accounting is independent of that decision. Whichever grade lands, the usage of every attempt is counted, so the discarded Claude API calls still appear in the totals. Re-running a whole case is a separate matter from retrying a transient 429 or 529 error, which calls for jittered backoff with capped attempts.